A project lead at a device startup returns from leave and wants to check how far the team's draft trial plan has progressed, without reading a thousand lines of text.

Anthropic's clinical-trial-protocol skill, in the anthropics/healthcare repository, tracks progress in `waypoints/02_protocol_metadata.json`. After writing the intervention file in Step 3, Claude updates that tracking file in four ways: it sets `step_3_status` to "completed", changes `protocol_status` to "intervention_complete", adds to the `sections_completed` array, and updates the notes. The skill's example metadata includes these fields:

```json
"protocol_status": "intervention_complete",
"step_2_status": "completed",
"step_3_status": "completed",
"step_4_status": "pending",
```

Values like these tell the project lead that the intervention details are written and that Step 4, which adds assessments, statistics and operations, is still pending.